An online tutoring company's desktop app needs three behaviors: a student enters a lesson, the app looks up the lesson in progress from any screen, and people exit when it is over. Hana, the developer, wants to know which calls cover these.

All three live on the `IZoomVideoSDK` object, the entry point of the Zoom Video SDK for Windows. The Windows API reference in the Zoom plugin for Claude lists them this way. `joinSession(context)` joins a session and returns an `IZoomVideoSDKSession*`, so joining also hands back the session object. `getSessionInfo()` returns the current `IZoomVideoSDKSession*`. `leaveSession(end)` leaves or ends the session and returns `ZoomVideoSDKErrors`.

```cpp
IZoomVideoSDKSession* session = sdk->joinSession(context);
IZoomVideoSDKSession* current = sdk->getSessionInfo();
ZoomVideoSDKErrors err = sdk->leaveSession(end);
```

Hana uses the first call for entering a lesson, the second for later lookups and the third for exiting.